The "Most popular" list in the Claude Marketplace names ten plugins, which are connections between Claude and a team's apps, data and tools. The marketplace describes them as "The plugins teams reach for first." In order of listing, they are Google Drive, Gmail, Google Calendar, Microsoft 365, Canva, Slack, Notion, Atlassian, Figma and Supabase.